**So a smaller token cap actually gives my request less time? I have one slow call in C# with `MaxTokens = 1024` and I'd like to override the deadline there only.**

Yes. In the Anthropic C# SDK, the 10-minute default for non-streaming requests shrinks when `MaxTokens` is under 20,000, and it can go as low as 30 seconds. A cap of 1024 falls inside that range, so your call gets a shorter default.

For a one-off override, put `WithOptions` in front of the call and give `Timeout` the `TimeSpan` you need. This version uses 42 seconds:

```csharp
using System;

var message = await client
    .WithOptions(options =>
        options with { Timeout = TimeSpan.FromSeconds(42) }
    )
    .Messages.Create(parameters);
```

`client` is your `AnthropicClient` and `parameters` is the `MessageCreateParams` for that request. Other calls on `client` keep their existing configuration.